Wondr Health's existing Zendesk bot, in place before the company built its AI coach Wonda, surfaced something unexpected. Participants in Wondr's weight management program were using it to ask questions anonymously that they wouldn't ask a human. Anthropic's case study on Wondr Health describes this finding as highlighting a great opportunity, one that pointed toward an AI coach.